**Q: I've turned on detailed tool logging for Claude Code. When Claude calls an MCP tool, where in the telemetry do I find the arguments it passed, and how do I tell which server handled it?**

Look at the `tool_result` OpenTelemetry event. With the logs exporter enabled and `OTEL_LOG_TOOL_DETAILS=1` set, it carries `tool_name` and `mcp_server_scope`, plus two payloads. The `tool_parameters` payload contains `mcp_server_name` and `mcp_tool_name`, which identify the server and the tool. The `tool_input` payload contains the call arguments.

One limit matters when you count calls: `tool_result` records MCP tool calls that ran without being interrupted. Whether a call was allowed or denied is recorded by a different event, `tool_decision`.